**Ten kinases in place of one**

Testing a panel of 10 kinases, building and screening a library of engineered organisms, and pursuing 3 related therapeutic targets share one idea: several options are tested side by side where a project might have relied on a single one. The purpose is a higher likelihood that the project succeeds. In Anthropic's Bio-Research plugin, the skill for assessing research risk lists this parallel testing among its mitigation strategies under the name "Multiple Candidates Approach".